**Decision guide: what to ask Claude for PowerPoint when a deck needs work**

Claude for PowerPoint takes requests in a built-in chat interface, so slide refinement happens inside PowerPoint. It can add slides, edit individual sections and elements, and transform text-heavy slides into native visuals and charts. The request to make depends on the problem.

**The argument has a hole.** Describe what is missing and let Claude fill it in. This common workflow replaces switching to a browser to draft text and then formatting a new slide manually.

**One headline is weak but the slide is otherwise fine.** Select only the title and give an instruction such as "Make this title more specific to the story we're telling." A generic title like "Regulatory Landscape" gets rewritten and the body content stays the same. Regenerating the whole slide is unnecessary for a fix this small, which helps when you are polishing a deck for a specific audience.

**The slide is a wall of bullets.** Ask for a visual layout and spell out its structure. For a slide covering four trends, you can request four blocks, one per trend, each holding the trend name, the key metric or growth figure, and one sentence on why it matters. Claude builds a scannable layout with the template's color scheme and fonts.

**The point needs a chart.** Claude can generate a native PowerPoint chart from data that is already in the deck or from data that you describe. The chart remains editable directly in PowerPoint, where you can reposition elements, adjust colors, and restyle labels.